# Lecture notes: who produces each MCP connector object

The MCP connector, a beta feature of the Claude Messages API, calls tools on remote Model Context Protocol (MCP) servers without a separate MCP client. Sorting its objects by origin makes them easier to remember.

**You write** the `mcp_toolset`, an entry in the request's `tools` array that configures one server's tools. It points at the server through `mcp_server_name`.

**The API records** an `mcp_tool_listing` block when it asks a server for its tools while producing a response. This happens under the `mcp-client-2026-09-15` or `mcp-client-2026-11-21` beta header. Listings come at the start of the response, one per server asked, and they also use `mcp_server_name`:

```json
{"type": "mcp_tool_listing", "mcp_server_name": "example-mcp",
 "tools": [{"name": "echo", "description": "Returns the text it receives.",
   "input_schema": {"type": "object",
     "properties": {"text": {"type": "string"}}, "required": ["text"]}}]}
```

**The model's call** appears as an `mcp_tool_use` block. Here the server field is spelled differently: `server_name`, next to `id`, `name` and `input`.

```json
{"type": "mcp_tool_use", "id": "mcptoolu_014Q35RayjACSWkSj4X2yov1",
 "name": "echo", "server_name": "example-mcp",
 "input": {"param1": "value1", "param2": "value2"}}
```

**The tool's output** appears in the same response as an `mcp_tool_result` block. Its `tool_use_id` repeats the call's `id`, which is how you pair the two.

```json
{"type": "mcp_tool_result", "tool_use_id": "mcptoolu_014Q35RayjACSWkSj4X2yov1",
 "is_error": false, "content": [{"type": "text", "text": "Hello"}]}
```

In this successful call, `is_error` is `false`. The `content` array holds `text` blocks, and it also holds `image` blocks when you get images from MCP tools.